**Controlling session content that leaves through MCP servers (Claude Code)**

When Claude Code calls a tool on an MCP server, session content can leave the machine with that call. Security teams watch this route in their OpenTelemetry backend by querying `mcp_server_connection`, `tool_decision` and `tool_result`. Restricting the route is a job for managed controls. Administrators have three keys to use, named `deniedMcpServers`, `allowedMcpServers` and `allowManagedMcpServersOnly`, along with the `managed-mcp.json` file.